**`description` for `create_calendar_event`**

`description` is the plain-language text in a Claude API tool definition, and it influences whether the tool gets used. Claude determines whether to call a tool from two things, the user's request and this text. For the `create_calendar_event` tool in Anthropic's tool-using agent tutorial, the text is a single sentence that mentions the action, the attendees and the optional recurrence. The relevant keys of the Python definition are:

```python
"name": "create_calendar_event",
"description": "Create a calendar event with attendees and optional recurrence.",
```